**Q: What can I actually put in the request body when I update an organization API key through the Claude API, and is any of it mandatory?**

The beta Update API Key endpoint, `POST /v1/organizations/api_keys/{api_key_id}`, has two body parameters: `name` and `status`. Neither one is required, and each also accepts null. `name` is the key's name, a string of 1 to 500 characters. `status` is one of `"active"`, `"archived"` or `"inactive"`. Because both are optional, you can send just one of them, both together, or even the empty JSON object `{}`. A body that sets both could look like this:

```json
{
  "name": "Developer Key",
  "status": "active"
}
```